**Q: Beyond the six elements, any pleading or class-action warnings in the litigation-legal plugin's 10b-5 template?**

Two. The §10(b) / Rule 10b-5 securities fraud template in the claim-chart skill of Anthropic's litigation-legal plugin warns that PSLRA heightened pleading standards apply in federal court. Under them, scienter must be pleaded with particularity giving rise to a strong inference. The template defines scienter as intent to deceive, manipulate, or defraud, or at minimum recklessness. Its second warning is that class certification requires additional *Halliburton* / *Amgen* analysis. Both points appear in the template's jurisdiction caveat, separate from the six baseline elements, which remain subject to the controlling law.